Shutting a laptop doesn't have to end work that is under way in the cloud. A task that the user has started can carry on, and it also keeps going when Claude Desktop is closed. What it loses with the app closed is access to local files on that computer. This behavior applies to cloud tasks in Claude Cowork.